A drone flight-planning assistant reads its model name from an environment variable, and different test jobs set different values. One test summarizes old turns through Claude API compaction (beta) and resends a recent turn's reasoning. It has never raised an error, which makes the developer suspicious.

Silence is weak evidence here, because a Claude model that can't read a thinking block drops it with no error. A test of kept thinking must use a model that runs the prefix check, the comparison of returned thinking with the conversation that produced it, and must use that model for the conversation, the compaction request and the follow-up alike. Claude Fable 5.1 is the first model to check sent-back thinking this way, so the Python test can pin it:

```python
MODEL = "claude-fable-5-1"
```

The follow-up also sets `prefix_mismatch_behavior` to `"error"`, under the `thinking-binding-controls-2026-08-01` beta header.